**Allowing the Git host on a self-hosted Claude Managed Agents server**

The Git host setting permits agents on a self-hosted Claude Managed Agents server to work in a Git repository: you allow the host in the server's settings first. It is distinct from the allowlist for MCP servers. The example agent in Anthropic's hosted GitHub guide needs an entry there as well, namely `api.githubcopilot.com`, in addition to the allowed Git host.